Not every permission answer comes from a person: a host application may decide one without putting the question to anybody. Release 0.3.336 of the Claude Agent SDK for TypeScript gave hosts a way to report such an answer for what it is. The classification to use is `config`, which that release added to `PermissionDecisionClassification`.